The same tool can require an explicit request early in a session and need none later. Anthropic's Python orchestration mode example for the Claude API does this with `claude-opus-5-6`, using mid-conversation system messages on models and platforms that support them. With the mode unconfirmed, fan-out to parallel agents waits for the user to ask for a workflow. Once a system message confirms the mode, consent stands, until another message such as this one ends it:

```python
MODE_EXIT = (
    "Orchestration mode is off. The Workflow tool's standard opt-in rule applies again."
)
```

Both rules, opt-in and standing consent, are written in the `Workflow` tool's description.